**`expectedName` in a plugin marketplace entry**

`expectedName` tells Claude Desktop on 3P which name a plugin marketplace must carry. The app compares it with the `name` in the fetched `marketplace.json` and rejects the fetch unless the two match exactly. This stops a renamed marketplace from silently replacing another. The entry below accepts only a catalog named `acme-internal`:

```json
{
  "source": "url",
  "url": "https://plugins.acme.example.com/claude/marketplace.json",
  "expectedName": "acme-internal"
}
```